A film-festival submission screener on Claude Sonnet 5 raises its reasoning level and gains a lookup tool once per session. Its developer charts how much of each prompt is served from earlier requests and wants that share to stay high.

Both a top-level effort switch and an added tool break the prompt cache, so timing matters. Compaction, which replaces history with a summary, offers the best moment. In Anthropic's August 2026 triage-agent test on Claude Sonnet 5 with the 5-minute cache, cache reads were 91% of prompt tokens when both changes came on the first request after the first compaction, matching the run with no changes. The share was 86% with the changes on the request that triggered compaction and 85% mid-session. On some newer models, such as Claude Opus 5.5, adding a tool can draw a 400 error from prefix checks on thinking blocks, even after compaction.